**An MCP server defined on the SSH host is silently skipped in Claude Desktop**

A server that is defined on the host, never loads, and produces no message in a Claude Desktop SSH remote session may share its name with one of the organization's managed MCP servers. Remote sessions always skip an entry in Claude Code's own configuration on the host when a managed server has that name. For this reason, duplicating a managed server into the host's configuration does not make it run there.